Marta runs a nightly script in which an agent tidies up a payments codebase. One morning the edits look wrong. She wants the files put back from her terminal without writing another program.

Her script uses file checkpointing in the Claude Agent SDK, which backs up files before the Write, Edit or NotebookEdit tools change them. Each prompt that starts a turn is a checkpoint, identified by its user message's UUID. Calling `rewindFiles()` (TypeScript) or `rewind_files()` (Python) is one way to restore files, and the Claude Code CLI is another. The CLI route works only if she captured both the session ID and the checkpoint UUID. It also needs the `claude` executable, which comes from installing Claude Code.

```bash
CLAUDE_CODE_ENABLE_SDK_FILE_CHECKPOINTING=true claude -p --resume <session-id> --rewind-files <checkpoint-uuid>
```